**`load_image_urls` in LlamaIndex**

`load_image_urls` is a LlamaIndex helper that converts a Python list of image URLs into image documents. The Claude Cookbook notebook "Multi-modal" (March 2024) imports it from `llama_index.core.multi_modal_llms.generic_utils` so that `AnthropicMultiModal`, LlamaIndex's class for image understanding with Claude, can describe a web-hosted screenshot. In the code below, `image_urls` is a list of URL strings defined earlier.

```python
from llama_index.core.multi_modal_llms.generic_utils import load_image_urls

image_url_documents = load_image_urls(image_urls)
```